Sofia consults for a retail chain and is sorting a role's grants into two piles: those about the company's organization and those about connectors. She has been guessing from the action names and keeps misfiling rows.

The Claude API's List RBAC Role Permissions endpoint, available to Claude Enterprise organizations only, labels this directly. Each permission has a `resource` object whose `type` names the kind of resource and determines which identifier fields are present. When the permission applies to an organization, `type` is `"organization"` and the object carries the organization's UUID in `organization_id`:

```json
{
  "organization_id": "3c4f5e6d-7a8b-49c0-9d1e-2f3a4b5c6d7e",
  "type": "organization"
}
```

Sofia's script can check `resource.type` first and read `organization_id` only on a match. The other kinds are `connector_tool`, `connector_scope`, `connector` and `all_connectors`, which make up her second pile.